**Skill use that no plugin row counts**

Some skill use is recorded with no plugin attached. Outside the Claude desktop app's sessions, skills enabled on a member's account can fall into this category. An administrator searching `GET /v1/organizations/analytics/plugins` in the Claude API will find it in none of the rows. The aggregate `third-party` bucket is no exception, as it holds only activity from plugins that were reported without a name. To measure skill use, the administrator queries the `/skills` analytics endpoint.